**Working out which computer a session came from**

Elijah manages a university robotics lab where students run Claude Code on shared workstations. When a dashboard shows a spike in activity, he checks a paper sign-in sheet to guess which machine was involved.

Claude Code's OpenTelemetry export can label the data itself. Setting `OTEL_RESOURCE_INCLUDE_HOST=1` adds the machine's name and ID to the resource attributes of metrics, events and traces, so all three kinds of telemetry identify the machine that the session ran on.

```bash
export CLAUDE_CODE_ENABLE_TELEMETRY=1
export OTEL_RESOURCE_INCLUDE_HOST=1
claude
```

The variable is disabled by default, which explains why Elijah's existing data lacked these attributes. It requires Claude Code v2.1.326 or later, so older installs in the lab need an update first.